Two to three hours for writing the report and 30 minutes for checking and delivering it: those are the time budgets for the last two stages of an earnings update in Anthropic's anthropics/financial-services repository. The longer stage spans Steps 13-14 and is titled Report Creation (Phase 4). The shorter one spans Steps 15-16 and is titled Quality Check & Delivery (Phase 5). Both come at the end of the workflow reference for the earnings-analysis skill, which ships inside the earnings-reviewer agent plugin.